A tutoring chat has grown long, and you want the next turns to build on a brief account of what was covered. If the chat lives on a Claude message thread (beta server-stored conversation, header `message-threads-2026-08-12`), the existing thread only accepts additions, so its early turns stay as they are. Produce the summary in your own application, place it in `messages` like any other message, add `system` and `tools`, and open a second thread. The request that does this is a create request, marked `"thread": {"type": "create"}`.